The Descript plugin for Claude offers a set of finishing edits that its Claude marketplace listing calls "Polish the cut." It can add titles, lower thirds (text graphics in the lower part of the frame), animated text, and b-roll (supplementary footage). It can blur or replace the background. It can also fix eye contact so that the speaker looks directly into the camera.